Farid's Google Cloud organization uses Domain Restricted Sharing, and he must let Claude Code clients reach a Cloud Run service even though they carry no GCP token. He isn't sure which deploy flag to choose.

Claude apps gateway does its own sign-in, so Cloud Run has to admit unauthenticated requests. Two `gcloud run deploy` flags do that:

- `--no-invoker-iam-check` disables the invoker IAM check. There is no `allUsers` binding to manage, and it works under Domain Restricted Sharing.
- `--allow-unauthenticated` grants `allUsers` the `run.invoker` role. It is the option for organizations that don't allow `--no-invoker-iam-check`.

Farid picks `--no-invoker-iam-check`, the flag used in the Google Cloud worked example, which is not a supported production deployment. Whichever flag is used, `--ingress` should stay set to limit the service to the corporate network; the example uses `--ingress=internal`.